**Q: I'm setting up an eval for my Claude-powered app. Does the `expected` field on each test case have to be the correct answer? Half my cases have no single right answer.**

No. Most cases carry an `expected` field next to the input, but its contents depend on how you grade. For a programmatic check such as exact match, it holds the literal target. For pairwise comparison, where a judge model picks the better of two outputs, it holds the baseline response to compare against. For a pointwise rubric, where a judge scores one output on its own, it might hold the per-case rubric text that the judge reads. Choose the grading method first and let the field's shape follow from it, not the reverse.